**Q: I'm writing one helper that builds Claude image blocks. Can base64 and URL images share a single schema for the `source` object?**

They can't share one, because the two source forms in the Claude API carry different fields. A base64 source has three: `type` set to `"base64"`, `media_type` such as `"image/png"`, and `data` holding the encoded string. A URL source has two: `type` set to `"url"` and `url` holding the address. The `type` key is the only name they have in common, so branch on the kind of input in your Python helper:

```python
def base64_source(image_data):
    return {"type": "base64", "media_type": "image/png", "data": image_data}

def url_source(address):
    return {"type": "url", "url": address}
```

Either result goes into the same outer content block, `{"type": "image", "source": ...}`, inside the user message's `content` list.